`BetaMessageBatchNewParamsRequest` represents a single request within a beta Message Batch in the Claude Go SDK, a batch being Messages API requests processed asynchronously through `client.Beta.Messages.Batches`. Its parameters are typed `BetaMessageBatchNewParamsRequestParams`. Inside those parameters, `Messages` takes `BetaMessageParam` values, where the standard batch type takes `MessageParam` values.

```go
req := anthropic.BetaMessageBatchNewParamsRequest{
    CustomID: "request-1",
    Params: anthropic.BetaMessageBatchNewParamsRequestParams{
        Model:     "claude-opus-5-6",
        MaxTokens: 16000,
        Messages:  messages, // []anthropic.BetaMessageParam
    },
}
```